**Worked example: finding a car for a coastal drive with Turo and Claude**

Suppose a traveler is planning a drive along the coast and would like a convertible for it. The Turo plugin, listed in the Claude marketplace on claude.com, is meant for this kind of task: it searches Turo car rentals from within Claude, drawing on the inventory of cars that Turo's community of hosts makes available.

1. The traveler opens the Turo page in the Claude marketplace and selects "Add to Claude," which opens in a new tab.
2. Next, the traveler tells Claude about the trip in ordinary words, for instance: "I'm planning a drive along the coast and I want a convertible." Describing the plans is the step that the Turo listing asks of the user.
3. Recommendations follow. The listing states that they are tailored to the plans described and that they arrive in seconds.

The same steps apply to a different trip. A second traveler heading to Tahoe could say that they need an SUV there, which is the other example that the Turo listing gives alongside the convertible for the coast. Only the description changes between the two cases.

Both travelers rely on the same small toolset. A tool, in this setting, is a named function that a plugin provides to Claude, and the Turo listing names exactly one:

```
search_vehicles
```